`claude-haiku-5-5` identifies Claude Haiku 5.5 on the Claude API. This string is the model's alias, the recommended model ID, and no separate full ID is listed for it. The model is Active, accepts up to 1M tokens of context and produces up to 128K tokens of output. Claude Haiku 4.5, the other current Haiku model, is limited to 200K and 64K. In the Python SDK, the Models API confirms the limits at runtime:

```python
m = client.models.retrieve("claude-haiku-5-5")
m.max_input_tokens   # context window (int)
m.max_tokens         # max output tokens (int)
```